**Q: So Anthropic stores my Claude Fable 5 traffic for a while. What checks it during that time?**

By default, the review is automated. Data retained from Covered Model usage is assessed by automated safety systems designed to flag harmful content. Claude Fable 5 is a Covered Model, meaning Anthropic has designated it for additional safeguards, and its prompts and completions are retained for at least 30 days by default.

The same default review applies to every Covered Model on every platform where it is available: the Claude apps, Claude Platform, Amazon Bedrock, Google Cloud Agent Platform, and Microsoft Foundry. The retained window exists because some forms of misuse only become detectable across many requests.